The `compact_20260112` edit configures server-side compaction, the Claude Messages API feature that summarizes a long conversation so the agent can continue from the summary. In the Claude Cookbook's agentic search harness (Python, published June 25, 2026), the edit sits in the `edits` list of `context_management`. Its `trigger` sets the input-token threshold, and `instructions` supplies a custom summarization prompt. The request also carries the beta `compact-2026-01-12`.

```python
CONTEXT_MANAGEMENT = {
    "edits": [
        {
            "type": "compact_20260112",
            "trigger": {"type": "input_tokens", "value": 200_000},
            "instructions": COMPACT_INSTRUCTIONS,  # custom prompt string
        }
    ]
}
```